**Q: After using `/verify` in Claude Code I found a new `.claude/skills/verify/SKILL.md`. Should I gitignore it? I expect it gets rewritten every session.**

It doesn't, so you can commit it. When the bundled `/verify` skill has to build and drive your app without a recorded recipe, it writes what worked to `.claude/skills/verify/SKILL.md`. The file goes at the repo root, or in the touched package directory in a monorepo. Later runs and other agents then follow the same steps. At the repo root, this recorded skill replaces the bundled `/verify`.

Claude edits the file only when it steered a run wrong, such as a command that failed or a missing step. Committing it therefore won't produce per-session diffs.